**Short menus and new overview pages in the Claude Console**

Reaching a page now means opening a short menu that belongs to one part of the sidebar, where previously there was one long list to scroll through. Every section has such a menu, while a new overview page exists for some sections only. Anthropic's changelog lists these menus and overviews as features of the new navigation in the Claude Console.